**Q: Where does the setup token go in Kubernetes for a Helm-installed Claude Enterprise MCP tunnel?**

It lives in a Secret named `tunnel-setup`, under the key `setup-token`. If the existing Secret holds the wrong credential, note which one before you delete it. Then recreate the Secret and paste the token when prompted:

```bash
kubectl -n mcp-tunnel delete secret tunnel-setup --ignore-not-found
(
  printf 'Setup token: '; read -rs TOKEN; echo
  [ -n "$TOKEN" ] && printf %s "$TOKEN" |
    kubectl -n mcp-tunnel create secret generic tunnel-setup \
      --from-file=setup-token=/dev/stdin
)
```

Success prints `secret/tunnel-setup created`. These commands assume the install name `mcp-tunnel`; substitute your own if it differs. Docker Compose skips this step because setup asks for the token directly. Research preview tunnels in claude.ai need release 3.0.0 or later for these steps.